Shelf cards at a wine shop are written by a batch job that calls Claude from Python. The job builds its own HTTP client and passes it in, and since the `anthropic` SDK went from 0.x to 1.x it dies on the line that creates the Claude client, before any card is drafted.

The error is a `TypeError`, which 1.x raises at construction when `http_client=` receives a client from the old `httpx` package. The SDK now runs on `httpx2`, the API-compatible fork of `httpx`, and it is a breaking change that HTTP objects passed in must come from the fork:

```python
import httpx2
from anthropic import Anthropic

client = Anthropic(http_client=httpx2.Client())
```

The same rule covers `AsyncClient` given as `http_client=`, plus `Timeout`, `Limits`, and the transports `HTTPTransport(...)`, `AsyncHTTPTransport` and `MockTransport`. The developer should check each of these wherever the job feeds one to the SDK.